**Two prompt cache lifetimes and the traffic that suits each**

Prompt caching on the Claude API stores the unchanged beginning of a request, called the prefix, so that later requests pay the low cache-read price for it. A cache entry lasts 5 minutes by default, and a 1-hour duration is also available. The longer lifetime costs more to write: 2x the input price, against 1.25x for the 5-minute cache. On either duration, a miss bills the whole prefix at the write price instead of the read price.

The choice depends on the gaps between consecutive requests in a conversation, and three patterns apply to any Claude model.

When turns arrive seconds apart, the 5-minute default is correct. With no pauses, Anthropic measured it at about 19% cheaper than the 1-hour setting on Claude Sonnet 5.5 and about 15% to 18% cheaper on Claude Opus 5.5.

A loop that waits on a person should use the 1-hour duration once about 1 gap in 20 or more falls between 5 minutes and an hour and few gaps exceed an hour. That threshold leaves a margin, because the break-even worked out from token counts is about 1 paused turn in 30 on Claude Sonnet 5.5 and Claude Opus 5.5. Prices put other models in the same range, since every current model uses the same write multipliers.

Very long absences favor the default again. A gap over an hour expires both durations, and the 1-hour setting then re-writes the prefix at its higher price. Use 5 minutes when about 60% or more of the pauses longer than 5 minutes also run past an hour.

Claude Opus 5.5, Claude Sonnet 5.5, Claude Fable 5.1 and Claude Fable 5.2 also have model-specific rules, involving extra keep-alive requests that refresh the 5-minute cache. Where one matches the traffic, it takes precedence over these general rules.